The `user` and `assistant` roles of the Messages API take over the job of the Text Completions turn markers in the `anthropic` Python SDK. When a 0.x prompt string alternates between markers, its parts map to `client.messages.create()` in 1.x as follows:

| Part of the prompt string | Destination |
|---|---|
| Instruction text before the first `HUMAN_PROMPT` | `system=` |
| A `HUMAN_PROMPT` turn | a `user` message |
| An `AI_PROMPT` turn | an `assistant` message |

The messages alternate just as the turns in the original string did.